While debugging a long browser automation run, a support engineer at a software company finds a keypress he did not expect. His question is where that call came from: did the model issue it itself, or did something else issue it for the model?

Browser tool use blocks in the beta Messages reference of the Claude API have a field for this, named `caller`, of type `BetaToolUseCaller`. It indicates which party invoked the tool call: the model directly, or a server tool on its behalf.

The field appears on blocks such as `BetaBrowserKeyToolUseBlock`, `BetaBrowserHoldKeyToolUseBlock`, `BetaBrowserHoverToolUseBlock` and `BetaBrowserJavaScriptExecToolUseBlock`, alongside `type`, `id`, `input`, `name` and `toolset_name`. It is optional, so his logging code should record `caller` when a block includes it and keep working when a block does not.